A recipe app offers Claude the code execution tool, the Claude API sandbox for Bash commands and file operations. Its developer notices that "how many tablespoons in a cup?" comes back as plain text, with no commands run, and assumes the tool is misconfigured.

The tool is working. On supported models such as `claude-opus-5-6`, Claude answers some requests directly even when it could run code. These are simple arithmetic, well-known math facts, simple unit conversions or translations, and factual, conversational, or creative requests. A kitchen conversion belongs to that group, and so does writing a dish description.

Some requests sit on the border, such as scaling a short ingredient list. When the developer wants code to run for one of those, the fix is to say so explicitly in the prompt, for example by adding "run code to verify this."